"I've found context size and prices. Where is the record of what Anthropic decided when it released this model?" Nkechi asks this while drafting a design note for a chess-coaching site that explains players' blunders using Claude Sonnet 5.5. The specification tables gave her the 1M-token context window, the 128K-token output limit and the release date of September 28, 2026, but they did not answer her question.

The Claude Sonnet 5.5 system card does. A reader might take it for a safety-testing report only, but it has two subjects: safety evaluations of Claude Sonnet 5.5 and the deployment decisions made for it. The address is https://www.anthropic.com/document/claude-sonnet-5-5-system-card.

Nkechi can cite the card in her note as the reference for deployment decisions, and keep the specification figures for the technical sections.